**Q: A colleague told me I can try the Nevis connector in Claude without signing up for Nevis. Is that right, and what would I do with it?**

Your colleague is mistaken. The Nevis MCP connector, which links Claude to the Nevis wealth management platform, requires an active Nevis account. With an account and the connector connected, you can ask Claude to look up your clients, review and update your tasks, and capture notes. According to the Nevis listing in the Claude marketplace, all of this happens without leaving the conversation, so a request to check a client and then record a note can be made in the same chat with Claude.